**Advisor choices when the main model is Opus 4.7 or 4.8**

*We run a mix of `claude-opus-4-7` and `claude-opus-4-8` and I'd love one advisor config for both. Is that possible, and could a Sonnet do the advising?*

One config works, because these two executors (the top-level request `model`) have identical lists in the Claude API advisor tool (beta). The advisor, set as `model` in the tool definition, can be:

- `claude-mythos-5-2`, `claude-mythos-5-1` or `claude-mythos-5`
- `claude-fable-5-2`, `claude-fable-5-1` or `claude-fable-5`
- `claude-opus-5-6`, `claude-opus-5-5`, `claude-opus-5`, `claude-opus-4-8` or `claude-opus-4-7`
- `claude-sonnet-5-6` or `claude-sonnet-5-5`

So two Sonnet models qualify. `claude-sonnet-5`, `claude-sonnet-4-6`, `claude-haiku-5-5` and `claude-opus-4-6` do not, and choosing one of them returns `400 invalid_request_error`.

```json
{
  "type": "advisor_20260301",
  "name": "advisor",
  "model": "claude-sonnet-5-5"
}
```